**A build that Claude Code ran shows a line starting "Disk full:" and no output. Did the build run or not?**

It ran. Lines beginning `Disk full:`, `Disk quota used up:`, or `Nearly out of inodes:` appear after a command that executed and exited with a nonzero code. Each names Claude Code's temporary directory, where Bash and PowerShell output is saved. Here is the start of one:

```text
Disk full: this computer's volume holding /tmp/claude-501 (Claude Code's temporary directory) has 3 MB free, so whatever this command printed was lost and its own writes may have failed with "No space left on device".
```

With this example, the printed output is gone and files the build tried to write may not have been written. Once the volume has room, have Claude run the command again.